A security architect writing up notes on Zendesk's custom agents, the Claude-powered agents that Zendesk customers create for their own service work, wants to record what Zendesk itself sees as the main security advantage of the setup. Abhinay Kathuria, Director of AI/ML at Zendesk, stated it directly: "Our most important security benefit is that Claude runs through the AWS environment we already operate and govern." The background is that Zendesk already runs its infrastructure on Amazon Web Services (AWS). It therefore serves Claude through Amazon Bedrock, inside the AWS environment and hosting regions it already operates. The architect can attribute the ranking of that benefit to Kathuria, since it is his assessment of Zendesk's arrangement.